A test run that is cut off partway has neither passed nor failed, and its result should say so. When Anthropic's async tool loop tutorial for the Claude Messages API stops a background `run_tests` call for the `web` package, the content reads "web: This tool call was stopped before it finished. Its outcome is unknown." The sentence makes no claim about how the tests went. What ends the call is the field beside the content in the `tool_result` block, `"status": "failed"`.